**I'm new to Bedrock. Claude Code is connected to Mantle and returns a 400 with my model's ID in the message. What is it telling me?**

It's telling you that the model isn't served on Mantle. A `400` from the Amazon Bedrock Mantle endpoint that names the model ID has that meaning. Mantle keeps a model lineup separate from the standard Amazon Bedrock catalog, so an inference profile ID like `us.anthropic.claude-sonnet-4-6` doesn't work there.

What you do next depends on how Claude Code connects. Without a gateway, choose a Mantle-format ID that Mantle serves, or run Mantle alongside the Invoke API so that other ID formats go to that API. Through a gateway, ask its operator which model IDs to use.